**Q: I have a big pile of prompts to run through Claude and nobody is waiting on the answers in real time. Is there a cheaper way than calling the Messages API one request at a time?**

Yes. Use the Message Batches API on Claude Platform, at `POST /v1/messages/batches`. It accepts ordinary Messages API requests and processes them asynchronously, meaning that you submit the work now and collect the responses later. Batched requests are billed at 50% of standard prices. That half-price rate covers all token usage in the batch, so it is not limited to the input side or the output side. In the TypeScript SDK, `@anthropic-ai/sdk`, you submit work with `client.messages.batches.create()`. Your workload suits this well because you can afford to wait for the results.